**Do I have to make my own certificates for an MCP tunnel?**

*I saw a long list of X.509 rules and got nervous. I'm no PKI person, I just want my tunnel running on Claude Platform.*

You can skip that work. MCP tunnels on Claude Platform (research preview) include a setup component that creates compliant certificates for you. It produces two:

- A CA certificate using ECDSA P-256, valid for 5 years.
- A server certificate using RSA 4096-bit, valid for 90 days, with a wildcard Subject Alternative Name (SAN).

The wildcard SAN covers all of the tunnel's routes. The detailed rules on extensions, key sizes and signatures become your job only if you decide to issue the certificates from your own PKI.